**I've been shipping React Native for years and assumed the Expo plugin for Claude was only about getting builds into the stores. Is that all it does?**

No, store deployment is one topic among several. According to its listing in the Claude plugin marketplace, the Expo plugin covers UI development with Expo Router, SwiftUI and Jetpack Compose components, and Tailwind CSS setup. It also covers API routes and data fetching. On the release side, the listing names CI/CD workflows, App Store and Play Store deployment, and dev client distribution. SDK upgrades and DOM components complete the list. Interface work, data handling and upgrades are therefore within the plugin's stated scope alongside publishing.